A freelance consultant has promised a client a prototype built with Claude by the end of the week. He has no budget for a course, and the scattered snippets he has found leave out the parts that connect one step to the next. He wants something whole that he can execute and then modify.

Claude Cookbook is a free, open library of practical guides and runnable examples for building with Claude. Each one is a complete, working build, written by Anthropic's Applied AI team and by community contributors. The aim of each is to show exactly how something is done, end to end, in code that can be run and adapted. The consultant can pick a build, run it as written, and then change it to suit his client. Claude Cookbook is also the basis for Cooking with Claude, Anthropic's series of live sessions led by the builds' authors.